When an MCP (Model Context Protocol) client needs to find out which tools a server has, it asks the server for a listing. A tool here is something the server provides and the client can invoke. Under the 2026-07-28 schema, the client makes this request with the method string `"tools/list"`, and the schema's name for the request type is `ListToolsRequest`. Invoking one of the tools is a separate method, `tools/call`.